Deletion by the developer is what ends the life of an agent session's transcript in Claude Managed Agents (beta). Sessions are stateful resources, so their transcripts remain stored until you remove them. As for data retention arrangements, the feature is listed as not eligible for zero data retention, abbreviated ZDR. The one configuration excepted from that status is self-hosted Managed Agents under Legacy ZDR.